**What does "Active (legacy)" on Claude Fable 5's status line commit Anthropic to? I need wording for our vendor-risk sheet.**

It means two things. "Active" says Claude Fable 5 is still served, so requests that name it continue to work. "Legacy" says a newer model has taken over as the current Fable release, namely Claude Fable 5.2, and Anthropic suggests you consider moving to it.

For your sheet, record these dates: Anthropic released Claude Fable 5 on June 9, 2026, and its retirement will come no sooner than June 9, 2027. Treat that second date as a floor. It marks the earliest point at which the model could be retired and is not a scheduled shutdown day.